**Five Sentry tools, limited apart from scopes**

Access to Sentry is bounded at two levels in Anthropic's error-fixing example for Claude Managed Agents. OAuth scopes limit the stored token, and an independent allowlist limits which MCP tools the agent can call. That list has five entries: `search_issues` and `search_events`, the lookups `find_organizations` and `get_sentry_resource`, and `analyze_issue_with_seer`, named for Seer, Sentry's paid add-on. The agent configured this way belongs to the sentry-autofix quickstart.